**Why did Anthropic turn my endpoint off?**

When events stop reaching a Claude API organization webhook endpoint (a beta feature), two values on the endpoint object help. One shows whether it is on or off, as `enabled` or `disabled`, and that is `state`. The other carries Anthropic's reason for disabling it, or `""` if Anthropic hasn't done so, and that is `disabled_reason`.